**Questions and answers: per-request input on an authenticated MCP server**

These answers reflect SEP-2567 (created 2026-03-11), the proposal that makes the Model Context Protocol sessionless and has servers carry cross-call state through state handles, meaning server-minted strings such as a `basket_id`.

*Can my server still show different tools to different users?*
Yes. Every request carries its own credentials, so varying `tools/list` by principal or scope relies on per-request input and not on connection state. SEP-2567 leaves that possible.

*Can it reveal more tools once the model has connected to a database?*
No. The pattern in which calling `connect_database()` adds `query` and `list_tables` to later `tools/list` results is no longer permitted. The server always lists both, gives them a `connection_id` argument that `connect_database()` returns, and records the dependency in the input schema and description. A call without a valid `connection_id` gets an error telling the model to call `connect_database()` first.

*If a caller presents a valid handle, is that enough to grant access?*
Not where authentication exists. The SEP's non-normative guidance is that possession is not authorization, and that the server should validate `(handle, auth_context)` on each call. Handles will turn up in subagent prompts, chat logs and copy-paste buffers.

*A user's granted scopes changed. How does a client learn that its cached list is stale?*
That is the subject of SEP-2549, which defines a TTL (time to live) that the server advertises on list responses and how it interacts with `notifications/*/list_changed`. The two proposals divide the work: SEP-2567 takes away the session so that there is something stable to cache, and SEP-2549 says how long to keep it and when to invalidate.